Camera lens reviews live on a site that a photography shop's advisor agent isn't permitted to visit. The developer's shortcut is to add a reviews specialist with that site on its own permitted list and let the advisor delegate to it.

That shortcut fails on Claude Managed Agents (beta, header `managed-agents-2026-04-01`). In a multiagent session, an agent in the `predefined_agents` list of `subagents` can narrow what `web_search` or `web_fetch` reaches but never widen it. When it sets its own `allowed_domains`, the tool reaches only hosts that both its list and the session agent's list cover.

Suppose the advisor allows `example.com`, and the specialist allows `example.com` and `example.net`. The specialist can read `example.com` only. To open `example.net`, add it to the `allowed_domains` of the session's agent for the same tool, since each tool carries its own list.